**We've got sales reps, a production crew and two owners across a couple of branches. If everyone connects Trussi AI to Claude, won't they all see the same data?**

According to the plugin's listing in the Claude marketplace, they won't. Trussi AI, which connects the Trussi roofing CRM to Claude, is described as scoped automatically by role and branch, so that reps, production staff and owners "each see the right data." In other words, what a person gets back depends on the role they hold and the branch they belong to, and the listing says this scoping is applied automatically.